**Describing a custom style in plain language for Code in Claude Desktop**

A user who describes a style in ordinary words can have Claude Desktop draft a custom style from that description through "New style…". Checking or changing the style can be done by typing `/output-style` or by using the session menu's "Output style" submenu, and the default is chosen in Settings › Claude Code. These controls belong to Claude Code output styles, which v1.44121.1 added to Code on 2026-09-02.